**Q: Three Capabilities toggles I can't place: Enable tool search, Skip WebFetch domain check, Disable bundled skills and workflows. What do they do in Claude Code?**

All three are on the **Capabilities** page of the Enterprise Admin Console, under **Organization settings > Desktop 3P**, and Claude Code in the terminal follows each one.

- **Enable tool search**: when requests go to a gateway, Claude Code uses MCP tool search unless this setting is off. It requires Claude Code 2.1.359 or later.
- **Skip WebFetch domain check**: Claude Code skips the domain safety check.
- **Disable bundled skills and workflows**: this turns off the bundled skills and workflows.